Tactiq is a plugin listed in the Claude marketplace. It lets users search, read and summarise meeting transcripts and meeting summaries directly from Claude. Three video meeting services are covered: Google Meet, Zoom and Microsoft Teams. Its marketplace page is at claude.com/marketplace/plugins/tactiq and carries an "Add to Claude" link.